**Organization-uploaded desktop extensions in Claude Desktop**

A desktop extension is a local Model Context Protocol (MCP) server, packaged with MCPB (MCP Bundles), that runs on a person's device inside the Claude desktop app. On Team and Enterprise plans, an organization has two controls over these extensions. It can upload desktop extensions of its own for members to install, and it can limit which extensions members are allowed to install. Members find uploaded extensions through **Browse extensions** in the app, and they need to be signed in to claude.ai to install one.